**Delete RBAC Group and `"scim"` groups**

The Claude API's Delete RBAC Group endpoint (`DELETE /v1/organizations/rbac_groups/{rbac_group_id}`) has an exception for groups that came from an identity provider. Such groups carry the source type `"scim"`, and they cannot be deleted via the API while a directory is connected. The endpoint is part of the RBAC Groups API, which is offered to Claude Enterprise organizations only.